A parent volunteer who prints and trims materials for a fourth-grade class has run into three nuisances: a last number clipped off a diagram, pieces that came out the wrong size, and page elements that do nothing on paper.

The Design canvas guide claude-artifact.md, in Anthropic's k12-lesson-plan-creation skill (repository anthropics/k12-teacher-skills), addresses each one for the printable pages Claude builds. A number line or other drawing keeps its end labels and marks inside its own box with room to spare, since whatever touches the edge is cut off. Cut-outs are drawn at true size. And nothing goes on a page that only works on a screen. These rules belong to the guide's requirements for keeping pages printable, as the teacher exports the canvas pages to a PDF and prints them.